You read a finding about one of your agents on a self-hosted Claude Managed Agents server and decide that it should stop, but automatic pause is turned off. The agent can still be halted, because risk detection, the feature that reviews sessions and flags risky behavior, lets you pause a flagged agent yourself. Any sessions that the agent is running stop when it is paused.